# Annotated request fragments: asking Claude Fable 5.2 for fast mode

Fast mode is requested in one of two ways, depending on where Claude Fable 5.2 is hosted. The JSON fragments below show only the fields that matter.

**Fragment A: the `speed` setting**

```json
{"model": "claude-fable-5-2", "speed": "fast"}
```

This is a Messages API request on the Claude API. The same `speed: "fast"` setting works on Claude Models on Google Cloud (Anthropic managed) and on Claude Models on Google Cloud (Google managed). On the Google managed option, Google Cloud sets the prices.

**A dedicated model ID instead**

Claude in Microsoft Foundry offers fast mode for deployments hosted on Anthropic. There the mode has its own model ID: requests go to a `claude-fable-5-2-fast` deployment, and `speed` is left out.

**Fragment B: no fast mode**

```json
{"model": "claude-fable-5-2"}
```

The `speed: "fast"` setting has to come out in Claude Managed Agents. It also has to come out on any platform or hosting option where the fast mode availability list doesn't include the model being moved to.

**What the setting costs on the Claude API**, in USD per million tokens:

| Model | Standard input / output | Fast mode input / output |
|---|---|---|
| Claude Opus 5.5 | $4 / $20 | $8 / $40 |
| Claude Fable 5.2 | $8 / $40 | $16 / $80 |

At either speed, Claude Fable 5.2 is double the Claude Opus 5.5 rate for input and output. Prompt cache reads are $0.20 USD per million tokens on both of these models.

Claude Mythos 5.2, which is available only to organizations verified through Anthropic's verification programs, also supports fast mode in Messages API requests. Its fast mode price on the Claude API matches that of Claude Fable 5.2.